**Is the default workspace on Claude Platform just a starter workspace that I can configure like the ones I make myself?**

It follows different rules. Every organization has a default workspace, and you cannot archive it, delete it, or change its name. The Update Workspace endpoint accepts the default workspace's ID, but it rejects a request that supplies a new name.

Membership works differently as well. The default workspace has no member list of its own, because each person's organization role determines their access to it.

For a workspace you can staff and configure individually, create an additional one. Each additional workspace can be assigned its own members, service accounts, Developer API keys, and resource limits.